**Auditing what members run without fetching each plugin version**

An audit of the plugin content that Claude Enterprise members are currently given needs no per-version lookups. Listing plugins through the Plugins API is enough, because the scan result (`content_scan`), the component list (`components`), the classification (`reach`: `contained`, `privileged`, `remote`, or `null`), and the metadata in `display_name`, `description`, and `manifest_version` all reflect what members are served. A newer upload may exist that these values do not cover. The newest version appears as `latest_version_id`, and the one the fields describe is `served_version_id`; each starts with `pluginver_`.